**Code review: TypeScript page-reading helpers for browser use**

This patch belongs to a hand-written executor, the code that runs calls from the Claude API's browser use tool (`browser_toolset_20260801`). The author handles tool calls directly instead of using the TypeScript SDK's browser toolset class, which is in beta.

```typescript
function includeOffscreen(filter?: string): boolean {
  return filter === undefined || filter === "all";
}

function capTree(text: string): string {
  return text.slice(0, 50000);
}

function limitMatches(matches: string[]): string[] {
  return matches;
}

function treeDepth(depth?: number): number {
  return depth ?? 0;
}
```

**`includeOffscreen`.** An omitted `filter` on `read_page` means every visible element, not everything on the page. `"interactive"` restricts that to visible interactive elements, and only `"all"` adds elements outside the viewport. Change the body to `return filter === "all";`.

**`capTree`.** The 50,000-character limit is right, but the cut is silent. The text has to state that it was capped, which prompts the model (`claude-opus-5-5` here) to retry with a lower `depth` or a `ref` for one element's subtree.

```typescript
function capTree(text: string): string {
  const note = "\nOutput capped at 50,000 characters.";
  return text.length <= 50000
    ? text
    : text.slice(0, 50000 - note.length) + note;
}
```

**`limitMatches`.** `find` returns up to 20 matches, so use `matches.slice(0, 20)`.

**`treeDepth`.** The default is 15 and the minimum is 1. Apply the default and reject anything below 1.

**Missing checks elsewhere.** The API describes numeric bounds to Claude but leaves enforcement to us. Please add validation for `scroll_amount` on `scroll` (1 to 10 notches, default 3), `repeat` on `key` (1 to 100, default 1), and `duration` on `hold_key` and `wait` (0 to 30 seconds).